Marisol manages finances for a small video production studio that pays its freelance editors and camera operators through Wingspan. She would like to ask plain questions about those people and their payments in a chat, and she does not want anything changed in the account before she has seen it.

The Wingspan plugin, listed in the Claude marketplace at claude.com/marketplace/plugins/wingspan, covers both needs. With it, a user can ask Claude about the contractors they pay through Wingspan, what they owe them and what is holding up a payment. The same plugin lets the user onboard contractors and log payments as drafts, with a preview before anything is written. Marisol can start from the "Add to Claude" link on the listing, then ask why an editor's payment is held up.